Showing and hiding panes around a Claude Code session in Claude Desktop's Code tab does not need the mouse. On macOS, the terminal toggles with Ctrl and the backtick key, the diff view with Cmd+Shift+D, and the Browser pane with Cmd+Shift+B. To pick out an element inside the Browser, press Cmd+Shift+S. Whichever pane has focus closes with Cmd and backslash, and a side chat opens with Cmd and semicolon. On Windows and Linux, substitute Ctrl for Cmd.